**How long the environment key and the dispatcher certificate last**

Environment keys and the dispatcher's certificate both expire in a Kubernetes deployment of self-hosted Claude Managed Agents, on different schedules. The key is what a process that polls the server for work presents, and it is valid for 365 days. The certificate belongs to the dispatcher, the component that gives each session its own sandbox pod, and it is valid for 825 days. Renew each one ahead of its expiry. For the key, the server adds a reminder: in the last 30 days, every request made with it logs a warning that begins `environment key is within 30 days of expiry`.